An empty login name is enough to make the Claude Tag API (beta, Claude Enterprise organizations only) reject a Bundle credential with `400` and no error code. So is a name longer than 512 bytes, or a password above 8,192 bytes. These are the limits on a `basic` credential: the name goes in `username`, which has a range of 1–512 bytes, and the password goes in `password`, which has a ceiling of 8,192 bytes. If the API refuses a field while adding a credential, it stores nothing.